Haruto has a PNG screenshot of a bus timetable on disk and a Python script that so far only sends text to Claude. He wants to ask a question about the picture. In the Claude Messages API, a `user` message's `content` can be a list of content blocks, and a picture travels as a block of type `image`. Its `source` has `type` set to `base64`, a `media_type` such as `image/png`, and `data` holding the file's bytes encoded as a base64 string. The Claude Cookbook's vision best-practices notebook (May 8, 2024) places the image block first and follows it with a `text` block containing the question. For a JPEG photo it sets `media_type` to `image/jpeg`. Haruto follows that shape with `claude-opus-5-5`:

```python
import base64
from anthropic import Anthropic

client = Anthropic()

with open("timetable.png", "rb") as image_file:
    data = base64.b64encode(image_file.read()).decode("utf-8")

message_list = [
    {
        "role": "user",
        "content": [
            {"type": "image", "source": {"type": "base64", "media_type": "image/png", "data": data}},
            {"type": "text", "text": "When does the last bus leave?"},
        ],
    }
]
response = client.messages.create(model="claude-opus-5-5", max_tokens=2048, messages=message_list)
```